After a security engineer named Jonah tightens the list of programs allowed to run on his company's Windows laptops, developers report mixed results from Claude Desktop. On some machines `ssh.log` says that the program gave no answer, and on others the remote connection fails outright.

The laptops use a per-user OpenSSH client, an SSH program under `AppData\Local` named in `sshClientPath` (Claude Desktop 4.4212.0 or later). When application control blocks that client, Claude Desktop's built-in SSH client tries the connection instead, and `ssh.log` in the logs directory records that the program gave no answer. When the `ssh-keygen.exe` beside the client is blocked too, the connection fails.

Jonah fixes both cases by allowing the two files in the application control policy: the client at `%LOCALAPPDATA%\Programs\Git\usr\bin\ssh.exe` and the `ssh-keygen.exe` in the same folder.